A nightly job at an online furniture retailer removes abandoned merchandising projects from claude.ai. Some nights the request hangs until the client gives up, or a server error comes back, and the job pages the on-call engineer instead of continuing.

These outcomes call for another attempt. The job uses Delete project in the Compliance API, available to Claude Enterprise organizations with a `delete:compliance_user_data` key. For a project in the new projects experience, a timeout or a 5xx response should be followed by repeating the call with backoff, so that the pauses lengthen between attempts. The one exception is a response with the `x-should-retry: false` header, which means the call should not be repeated.

Multiple attempts are expected, because deleting a project with many sessions can take several calls. The job can stop once a 200 arrives, since that means the project is gone.